**Cloud sessions in Claude Desktop**

Cloud sessions are Code tab sessions in Claude Desktop that run on Anthropic-managed infrastructure by default, in contrast to local sessions on your own machine. A cloud session continues in the background even if you close the app. Its usage counts toward your subscription plan limits, and there are no separate compute charges.